A logistics company runs a dispatch agent on its own self-hosted Claude Managed Agents server. The agent calls an internal MCP server that accepts only OAuth access tokens. The team doesn't want to keep pasting tokens in by hand, so it tries to store a vault credential of type `wag`, and the server won't accept it.

Workload authorization grants are the feature for this job: the server asks an OAuth authorization server for the agent's access token. It needs to know which ones to ask, and that list is `agent_identity.wag.authorization_servers`. The setting is file-only, so it goes in the server's YAML settings file and has no environment variable. While it is missing, no new `wag` credential is accepted, and calls under an already stored one fail.

Grants have two further prerequisites: the agent identity settings (`agent_identity.issuer` and one place for the signing key) and entries in `mcp.allowed_hostnames`.